On Claude Platform on AWS, an organization creates neither a Compliance Access Key nor an Admin API key for the Compliance API. It reads the Activity Feed and calls the Safety Cases API with the platform's base URL and credentials. Claude Models on Google Cloud (Anthropic managed) works the same way, with one difference in the address: the organization uses the platform's credentials and its base URL without the workspace.